On Amazon Bedrock and Claude Models on Google Cloud (Google managed), a successful response to a request carrying a user profile ID is not proof that the ID is yours. A user profile ID identifies an end customer through a profile created in your Anthropic organization. These two platforms reject malformed IDs with a `400` (Bedrock on the requests that can carry one), yet success leaves open whether the ID matches any profile you created.